Could Anthropic's roles call the encryption key directly, outside of bucket traffic? An engineer at a stock-music library raises this while reading the CloudFormation template for a customer-held Amazon S3 bucket with Enterprise Frontier Safeguards (EFS).

For the ingest, read and maintenance roles, the answer is no. Their grants on `RetentionKey`, the KMS key that encrypts the bucket, each carry this condition:

```yaml
Condition:
  StringEquals:
    kms:ViaService: {"Fn::Sub": "s3.${AWS::Region}.${AWS::URLSuffix}"}
```

Encryption and decryption are therefore allowed only through Amazon S3 in the stack's region. The actions differ by role. Ingest's `EncryptThroughS3` grants `kms:GenerateDataKey` and `kms:Decrypt`, so it includes decrypt despite its name. Maintenance's `EncryptAndDecryptThroughS3` grants the same pair. The read role's `DecryptThroughS3` grants `kms:Decrypt` alone.